Amara runs data operations at a regional library network and keeps a spreadsheet log of every change to the cataloguing skill her team uses. She has been typing entries by hand after each upload and wants her script to fill in the row.

The response from the Claude API's Create Skill Version endpoint (`POST /v1/skills/{skill_id}/versions`) supplies the columns. It is a `SkillVersion` object with six fields: `type`, which is always `"skill_version"`; `id`; `created_at`, an ISO 8601 timestamp of when the skill was created; `description`; `name`; and `skill_id`.

```json
{
  "id": "id",
  "created_at": "2024-10-30T23:58:27.427722Z",
  "description": "description",
  "name": "name",
  "skill_id": "skill_01JAbcdefghijklmnopqrstuvw",
  "type": "skill_version"
}
```

Amara's script parses this JSON from the 200 response and writes the values into the log.